Two engineers on a screenwriting feedback app disagree. One knows the app trims old messages and expects that to be named as the cause of lost prompt reuse. The logs keep blaming the tool list instead, and the other concludes that the message history must be fine.

Neither conclusion follows. Cache diagnostics on the Claude API compares a request with the one identified by `diagnostics.previous_message_id`, and its `cache_miss_reason` reports only the earliest divergence. Anything that differs later might be hidden behind it. A `tools_changed` result therefore says nothing about the messages; `messages_changed` is reported when model, system and tools all match. The team should fix the reported problem first by sending the same tools in a fixed order, run the conversation again with the `diagnostics` object on every turn, and see whether a further reason now appears.